A photography-critique app starts condensing its history at the same moment it requests feedback on a newly described portrait. The feedback lands before the summary does, and the developer wonders whether to throw it away, since keeping it would stack one assistant message on another.

It should be kept. With on-demand compaction (Claude API beta, `compact-2026-09-04` header), the summary in the `compaction` block covers only what the compaction request contained. A turn taken while the API was still writing it, like this reply to the last summarized `user` message, is absent from the summary and goes directly after the block, unedited:

```json
[
  {"role": "assistant", "content": [{"type": "compaction", "content": "...", "signature": "..."}]},
  {"role": "assistant", "content": "The background is competing with the subject."},
  {"role": "user", "content": "How would you crop it?"}
]
```

Consecutive `assistant` messages are acceptable here because the block remains first. Compaction in the background builds on this same behavior.